An engineer at a three-person startup has built software that reads scans, and the founders want to know which similar products already reached the U.S. market and by what route. They also plan to sell in Europe.

The Arca Life Sciences plugin (Arca FDA, Trials & PubMed in the Claude marketplace) covers medical device research of this kind. It includes 510(k) database search, PMA (premarket approval), predicate devices and substantial equivalence, which bear on the question of comparable products and approval routes. It also lists AI-enabled devices, GUDID and UDI, and for the European side, EU MDR and IVDR. The engineer gets citations to original sources with the results. The plugin is read-only and cannot file submissions, so it helps with background research, not with the application itself.